**Would switching from `requests` to `httpx` fix a Python poller for Claude Managed Agents events that blows past its timeout?**

It wouldn't, since both libraries behave the same way here. `requests` `timeout=(c, r)` and `httpx.Timeout(n)` are per-chunk read timeouts that reset with every byte received. Neither caps total wall-clock time, so a trickling connection can block indefinitely.

For a hard deadline on raw-HTTP polling, track `time.monotonic()` at the loop level and bail out explicitly:

```python
import time

deadline = time.monotonic() + 90
while True:
    if time.monotonic() >= deadline:
        raise TimeoutError("event polling deadline passed")
    read_next_chunk()  # your own raw-HTTP read
```

The preferred route is to drop the hand-rolled HTTP and use the SDK's `sessions.events.stream()` or `sessions.events.list()`.